**I manage Claude Code for our company. I want sandboxed commands restricted in home directories, apart from `~/work`, with no way for other settings files to add exceptions. What's the config?**

Deploy this in `managed-settings.json`:

```json
{
  "sandbox": {
    "filesystem": {
      "denyRead": ["~/"],
      "allowRead": ["~/work"],
      "allowManagedReadPathsOnly": true
    }
  }
}
```

The `denyRead` entry limits what sandboxed commands can read in the home directory, and `allowRead` opens `~/work` again. Setting `allowManagedReadPathsOnly` to `true` makes Claude Code ignore `allowRead` entries from user, project and local settings. Note that on Linux and WSL2, the working directory and paths granted write access stay readable even inside the denied home directory.